Two people administer a code review agent that their game studio runs on Claude Managed Agents. The agent has been flagged, and they agree with the recommended fix. One prefers to edit the agent herself. The other does most of his work in Claude Code and was about to retype the recommendation there.

Risk detection in Managed Agents supports both habits. Clicking **Open agent** lets an administrator change the agent directly. For the other route, look under **Fix with Claude Code**: **Show full prompt** displays the prompt so it can be read first, and **Open in** sends it to Claude Code, so no retyping is needed.

Applying the fix isn't the last step. Existing sessions keep the tools that they started with, so those sessions still have to be updated or archived.